**`session.deleted` (Claude API, Managed Agents beta)**

`session.deleted` is the event that the Managed Agents session stream, `GET /v1/sessions/{session_id}/events/stream`, emits when a session has been deleted. Its schema is `BetaManagedAgentsSessionDeletedEvent`. Besides `type`, it has an `id` string and a `processed_at` date-time that records when the deletion happened. The event terminates any event stream that is active for the session, and nothing more is emitted for that session afterward.

```json
{
  "type": "session.deleted",
  "id": "sevt_011CZkZGPp1iBcp4kaQSihUm",
  "processed_at": "2026-03-15T10:00:00Z"
}
```